Scripts, which make calls in a Claude Managed Agents session with async tools, are not represented as spans in OpenTelemetry. The feature is in beta (header `managed-agents-2026-04-01`), and OpenTelemetry spans are supported alongside async tools, but no span is created for a script itself. A trace does contain other spans, such as turn spans, each covering one period of `running`, and spans for calls that the API runs. Searching that trace for a script span returns nothing.